Claude Code adjusts to the hosting option of a Claude deployment in Microsoft Foundry. When it recognizes that the deployment is hosted on Azure, it adapts its feature set automatically. This matters because Azure-hosted deployments lack several features that deployments hosted on Anthropic have, including code execution, Agent Skills, programmatic tool calling and the Files API, and they return `400 Bad Request` for requests that use them.